**Twelve MCP servers and nine API keys**

Twelve credentials for MCP servers plus nine environment-variable credentials for API keys add up to 21, which is one more than a single store can take in Claude Managed Agents (beta). Mixing the two types brings no extra room, because both count toward one total. The store in question is the vault, and its ceiling is 20 credentials per vault.